A developer of a chat feature catches an error from the Anthropic Ruby SDK and asks two things: has the request already been tried again, and why does the HTTP status tell her so little when a stream fails halfway?

On the first, the SDK raises `APIStatusError`, its error for a service that answered with an error, only once the retry policy is done. Responses with status 408, 409, 429 or 5xx, or whatever the `x-should-retry` header says, are retried first.

On the second, an `error` event can arrive inside an otherwise successful stream. It goes through the same `APIStatusError.for` factory, built off the response that is already open. In that case `type`, the parsed error type, says more than `status`, so her streaming handler should read `type`.